# Briefing: the sending rules in outreach-composer

**Subject.** The outreach-composer skill, part of Anthropic's small-business plugin, drafts outreach emails for a business owner. It names sending email under the owner's name as its highest-consequence action and sets these rules for Claude.

**Approval is per batch.** Nothing is to be sent without an explicit yes for that specific batch. Before asking, Claude is told to state exactly what will happen: how many messages, to whom, on what schedule and from which account.

**Approval does not carry forward.** In the skill's words, "Approval for message one is not approval for the sequence." Follow-ups are either confirmed separately or set to draft so that the owner releases each one.

**Inferred contacts get their own flag.** A contact marked "inferred" is never to be sent to without being flagged separately. The skill explains that bounces at volume damage the owner's sending domain for months, and the damage reaches the owner's real customer mail.

**Mailchimp holds drafts only.** When Mailchimp is connected, an approved sequence can be saved there as campaign content. The skill treats it as a drafting destination and not a send route: nothing placed there goes out by itself, and the owner does the scheduling and presses send inside Mailchimp.

**No mail connector means draft-only.** In that case Claude is to produce copy formatted to paste anywhere. The skill regards this as a complete outcome and not a degraded one, noting that plenty of owners prefer to send from their own client anyway.